# Deciding whether the InHeat Control plugin fits a task

InHeat Control is a plugin for Claude, listed on the marketplace at claude.com. The questions below compare a task with what the plugin offers.

**Are you an InHeat customer in the European Union?** The plugin is meant for that group. Its subject matter is the set of buildings, apartments and controllers that the customer manages in InHeat Admin.

**Do you need to look something up, or to change it?** InHeat Control is read-only. Asking about a controller fits the plugin, and altering that controller does not.

**Does the question fall within the topics that the skill covers?** The plugin's skill, called "control", gives Claude instructions for answering questions with the InHeat Control connector. It names six topics:

- projects
- buildings
- apartments
- controllers
- heating zones
- meters

**Is the connector still unconnected?** The "control" skill applies here too, because it also describes how to connect the InHeat Control connector.

**Do you want a report on a whole project?** The plugin has a command for that:

```
/project-health
```

Running it yields a weekly health report, and the scope of that report is one InHeat project.

An EU customer with a question about a meter or a heating zone is therefore covered by the "control" skill, while the same customer wanting a weekly view of a single project's health would use `/project-health`.